**Human oversight in Millennium's digital risk analyst**

The digital risk analyst that Millennium, the alternative investment management firm, is co-developing with Anthropic is framed as a supervised colleague rather than an independent decision maker. Anthropic's August 6, 2026 article describes it as an AI teammate that works under the supervision of Millennium's risk managers while surfacing new risk insights and forming opinions on how exposed the firm is to risk across asset classes.

Supervision enters at the level of findings. The analyst keeps information over time, recalls it later, and applies reasoning capabilities to help explain why risk changed from one day to the next. Millennium's human risk managers then validate those findings and enrich them.

According to the article, three mechanisms make the analysis secure and auditable:

1. The analyst logs its reasoning.
2. It tests its actions in sandboxed environments.
3. It requires human experts to evaluate and approve its decisions.

The third mechanism matches how Millennium's leadership described the work. Vlad Torgovnik, Millennium's Chief Information Officer, said, "At Millennium, we believe AI can help set a new bar for what our people can achieve." He said the collaboration with Anthropic shows AI driving innovation in core parts of the business "while keeping human judgment at the center of decision making."